**Where Managed Agents IDs are remembered between syncs**

After an agent file has been synced once, something has to remember the ID of the agent it produced on the Claude API. The same record lets a later `ant apply`, given no file arguments at all, know which files to reconcile: it takes all the ones already tracked. That record is `claude-lock.json`, which the Anthropic CLI writes during `ant apply` (version 2.18.0 or newer). It goes into the commit alongside directories such as `agents/` and `environments/`, so that later runs update the same resources and do not create duplicates.